The k12-teacher-skills Individual Contributor License Agreement v2.2 describes whom it is meant to protect. According to its opening paragraph, it is for the protection of the Contributor as well as the protection of the Company, meaning Anthropic, PBC, and its users. The same paragraph adds that the agreement does not change a Contributor's rights to use their own Contributions for any other purpose.